**Q: We defined our own Claude Code subagents with descriptive names. I expected those names in the gateway headers, but I only get `custom`. Bug?**

That's by design: a user-chosen agent name is never sent. The `x-claude-code-agent-type` gateway hint header (Claude Code v2.1.273 or later) reports the kind of subagent. Its value is a built-in type name such as `Explore`, `Plan`, or `general-purpose`, or else `custom` for a user-defined agent, `teammate` for an agent team member running in the lead's process, or `fork` for a fork. The header is present only on a subagent's own turns. A subagent's compaction or side requests keep the agent ID but carry no type. Outside direct Anthropic API connections, hint headers require `CLAUDE_CODE_GATEWAY_HINT_HEADERS=1`.